The `inventory` tab shows on-hand quantity by part and location, and the `ncr-writeup` skill in Anthropic's Claude for Manufacturing plugin tells Claude to read it before the ERP when working out where suspect parts physically are. The instruction comes with a warning in the skill's reference: "A missing tab is not zero on hand." If the tab is absent, Claude is not to conclude that the plant holds no parts.